`returned output that cannot be used as an API key` is the text Claude Code shows in its terminal panel when the command in the `apiKeyHelper` setting prints something besides the key, such as a login banner or a log line. The panel explains what is wrong with the output but does not repeat the output itself. Before v2.1.227, Claude Code behaved differently: it trimmed surrounding whitespace from whatever the command printed and sent the result.